**Q: Sessions we deleted last week are back after a self-hosted Claude Managed Agents restore, and some won't go away. My instinct is to interrupt them. Good idea?**

Pause the agent instead. After a restore you must archive each session that ended after the backup and delete again each one you had deleted. A `running` session refuses both operations, and an `idle` session with a queued message can refuse the archive.

For those, pause the session's agent, wait until it is `paused`, and retry. Interrupting the session is riskier, because the agent can then answer a queued message again.

If you read the paused-agent list before the restore and neither noted nor archived this agent, unpause it after the last archive and delete.